Calls that Anthropic makes for a company's other customers can be accepted by the roles of an Enterprise Frontier Safeguards (EFS) bucket if the stack is scoped only to the organization named by `OrganizationId`. A bucket meant for one customer of a company that offers Claude to its own customers must not be deployed that way. Supplying that customer's user profile ID limits the roles to calls made for that customer. The ID goes in the CloudFormation parameter `UserProfileId`, which defaults to empty:

```yaml
AllowedPattern: "^(uprof_[A-Za-z0-9_]{1,58})?$"
```